Monday morning, a client service assistant named Rafael faces a backlog of to-dos. Some need reading, one has changed, one no longer applies, and a new one came out of Friday's call. He would like to handle them while talking with Claude.

Rafael's to-dos live in Nevis, which describes itself as "The AI platform for wealth management." Its MCP connector, the link that lets Claude work with Nevis, provides five task tools:

```
nevis_create_task
nevis_get_task
nevis_list_tasks
nevis_update_task
nevis_delete_task
```

Each chore has a matching tool. `nevis_list_tasks` and `nevis_get_task` serve for reviewing the backlog, `nevis_update_task` fits the changed item, `nevis_delete_task` removes the obsolete one, and `nevis_create_task` adds Friday's follow-up. With the connector connected and an active Nevis account, Rafael can ask Claude for these actions without leaving the conversation.